# Decision Guide: Stop the Sequence or Score the Problem?

When the `customer-inquiry-intake` skill in Anthropic's Claude for Manufacturing plugin finds that a customer request conflicts with what the plant can build, it either halts its automated sequence or carries the issue into the bid/no-bid score. These questions decide which.

**1. Is the violation a hard disqualifier?** There are three: the wrong process entirely, a part outside the plant's size envelope, and a certification the plant does not hold. Anything else goes to question 3.

**2. Can the violation be determined from stated facts?**
- *Yes:* the sequence ends at the check. The skill returns a no-bid recommendation with its specific reason, before any customer questions are drafted.
- *No, it depends on a missing field:* it is not a disqualifier and becomes a scoring input. The skill's reference file, `bid-no-bid.md`, calls stopping on a blank guessing, and notes that it would block the very question that settles the matter.

**3. Is it a softer issue?** A tight but achievable tolerance, an awkward material or a date that looks difficult all move forward as scoring input. None of them stops anything.

**What a stop does not do.** Only the sequence ends. The inquiry stays open, nothing about it is cancelled or closed, and the estimator can override and proceed.

**How to report on any branch.** The skill tells Claude to state each violated constraint individually and never to issue a blanket fail like "Does not meet plant capability". That wording sends the estimator back to work out which constraint failed. A named constraint lets them judge whether another machine can meet it, whether the customer would take a deviation, or whether it justifies declining.